`client`, `MODEL` and a block of limits open Anthropic's single-file Python example of an orchestration mode, a Claude API session switch for default fan-out to parallel subagents. In a normal run, `MAX_MAIN_TURNS` is 30 and `MAX_SUBAGENT_TURNS` is 15. The journal path comes from the `ORCH_JOURNAL` environment variable and falls back to a default file name.

```python
client = anthropic.Anthropic()
MODEL = "claude-opus-5-6"
REQUEST_TIMEOUT_SECONDS = 600
BASH_TIMEOUT_SECONDS = 60
TOOL_RESULT_MAX_CHARS = 8000
JOURNAL_PATH = os.environ.get("ORCH_JOURNAL") or "orchestration_journal.json"
```